Who actually executes an agent's shell and file tools when you host Claude Managed Agents yourself? You run the server, its database, and the sandboxes, and separate programs take work from the server and carry out those tools in the sandboxes. Their network reach comes from the container, VM, or other sandbox that hosts them, so the server's limited set of destinations says nothing about where they can connect. These programs are called workers.